**Unrecognized model names and the shorter system prompt**

A custom deployment name or an inference profile ARN is a model name that Claude Code may not recognize. On Bedrock, Vertex, Foundry and Mantle, names of this kind began receiving the shorter system prompt in version 2.1.312 on October 27, 2026, and having Sonnet or Haiku behind the name made no exception. Anyone who wants the full prompt for such a deployment sets this variable:

```
CLAUDE_CODE_SIMPLE_SYSTEM_PROMPT=0
```